**Can the `LSP` tool in Claude Code change my files?**

*Saw Claude calling something named `LSP`. Does it modify code?*

No. The `LSP` tool is read-only. It is how Claude does code navigation in Claude Code: with a code intelligence plugin installed and its language server running, Claude uses the tool to look up symbols through that server. LSP stands for Language Server Protocol, which the plugin uses to connect Claude Code to the server. Finding a definition or references this way works by symbol instead of by text search.

The lookups need a running language server, so they work in terminal sessions and not in cloud sessions, where plugin language servers aren't started.